Before the first scheduled run, a developer at a restaurant point-of-sale vendor audits the template she adopted for weekly payments-technology briefs. The agent is meant to write to Notion, so she assumes the run configuration arrives with everything attached, and she checks.

The template is the Field monitor quickstart for Claude Managed Agents. Its agent definition does declare a Notion MCP server, named `notion`, at `https://mcp.notion.com/mcp`. Its deployment, `Weekly field digest`, has a `vault_ids` key that lists the vaults attached to the deployment, and that list ships empty:

```yaml
name: Weekly field digest
agent: "./agent.md"
environment_id: "./environment.yaml"
vault_ids: []
```

Declaring the Notion server in `agent.md` does not put anything into this list, because the two settings live in separate files. Her audit note records that the template, as shipped, names no vault.